A 200K-token response is too long for a synchronous Messages API call to Claude Sonnet 4.6, where output is capped at 128K tokens. It falls within the 300K ceiling that batch requests can reach in beta. That higher ceiling exists on the Message Batches API for Claude Sonnet 4.6, Sonnet 5, Sonnet 5.5, Haiku 5.5, Opus 4.6, Opus 4.7, Opus 4.8, Opus 5 and Opus 5.5, and it is enabled by sending the beta header `output-300k-2026-03-24`.